Listing dispositions in Zoom Contact Center requires `contact_center:read:list_dispositions:admin`, and listing disposition sets requires `contact_center:read:list_disposition_sets:admin`. These differ from the OAuth scopes for getting one item, which are `contact_center:read:disposition:admin` and `contact_center:read:disposition_set:admin`. Creating uses the write action, and updating and deleting use their matching actions on the same two resources. The Dispositions table in the Zoom plugin's `granular-scopes.md` (anthropics/knowledge-work-plugins) records this under the resources `disposition` and `disposition_set`.